An agency has two new clients, a boutique hotel group and a regional phone carrier. Neither sells boxed goods, and the lead developer doubts that a shopping assistant template can cope with booking dates or regulated charges.

Two runnable examples in the Claude for commerce blueprint address these cases, each with a customer storefront and a merchant portal over fictional data.

The travel example suits the hotel group. Its storefront has date-bound inventory and an itinerary component. Its portal has an occupancy calendar and date-window rate moves.

The telecom example suits the carrier. Its storefront has account context, a plan matrix, and server-authored fee disclosures. Its portal shows plan mix, offers price moves that state the lines affected, and keeps regulated fees protected.

Both examples are open-source reference code in https://github.com/anthropics/commerce-agents, which the agency can fork and adapt for each client.